Claude Tag, the feature that lets people mention @Claude in a conversation and hand it work, is available in beta. Two plans include it: Team and Enterprise. As for platform, Claude Tag works in Slack today, which brings Claude's assistance into a team's workspace so that members can work with it without leaving Slack.